A copyright lawyer with no technical background dreads software setup, because it usually means editing cryptic settings files with strict indentation. The cold-start-interview skill in the ip-legal plugin, from Anthropic's anthropics/claude-for-legal repository, sets a different goal. It says the lawyer should leave the conversation "feeling like they just onboarded a sharp new paralegal who asked exactly the right questions." It also says the lawyer should never see a YAML config file. What she should see is a document about her practice that she can edit in plain English. That document is the practice profile, written to `~/.claude/plugins/config/claude-for-legal/ip-legal/CLAUDE.md`, using her own words where possible. She begins by running `/ip-legal:cold-start-interview` and answering questions about how her practice works.